Not everything on a startup founder's plate needs the founder. Some work can be fully automated, some calls for a person who could be someone else, and some genuinely requires the founder's own judgment. Those are the three groups into which a Launch stage (post-MVP) founder should sort an audit of their operational load, meaning the documented list of recurring tasks, decisions and workflows they handle. Anthropic's Founder's Playbook recommends having Claude Cowork do this categorization.